A florist takes orders on a marketplace website but prints delivery cards from an old desktop program. The developer's workaround runs two separate agents and passes the card text between them in a file.

A single Claude request can cover both. Anthropic's Python and TypeScript SDKs have a browser toolset and a computer toolset, both in beta. Create an instance of each, backed by drivers you supply, and list them together:

```python
tools=[browser, desktop]
```

Every call Claude makes carries a `toolset_name`, either `browser` or `computer`. The tool runner, the SDK helper that runs the agentic loop, reads that name and sends the call to the matching instance. The florist's task has the same shape as copying a webpage's heading into an open text editor: read on the web, then type on the desktop. These toolsets are not available in Managed Agents.